**Can I leave `context_management` on as a safety net while triggering summaries myself?**

Not on the same request. The Claude API's on-demand compaction (beta header `compact-2026-09-04`) uses the `compaction` parameter, and threshold compaction and context editing use `context_management`. A single Messages API request can't carry both parameters, so leave `context_management` out of the request that asks for the summary.

A second limit applies afterward. The on-demand call returns a signed `compaction` block, which you send first in `messages` on later requests. Threshold compaction, identified as `compact_20260112`, can't run on any request that carries such a signed block. It therefore can't serve as a fallback on the requests that continue from your on-demand summary.